**Storing validation failures in Intake & Assessment**

The Intake & Assessment subskill of the Prior Authorization Review skill (anthropics/healthcare) includes an implementation note on invalid codes. When an ICD-10 diagnosis code or a CPT/HCPCS procedure code turns out to be invalid, Claude is told to store the validation failure status. The reason is that Step 5, the Medical Necessity Assessment, checks code validity under the decision rules in the skill's rubric.md file.